Lena writes software for elevator technicians who ask questions from the job site. Her app pastes a full maintenance manual into every Claude API request, although a typical question concerns a single fault code on a couple of pages.

She can give Claude a narrower way to reach the manual. Instead of placing the whole document in the context, she provides a tool that returns only the pages or fields a task needs. The model calls that tool when a question comes in, and the rest of the long document stays out of the context. Fewer input tokens leave the model less to process before it starts replying.

This approach can add an extra call or more tokens downstream. Lena should measure the pasted manual and the lookup tool on her eval and keep the input shape that the results favor.